Markdown text sitting above the diffs in a hillclimb `report.html` explains the reasoning behind a change, and it comes from `change_rationale`. A companion field, `target`, picks what was changed from four options: `"code"`, `"tools"`, `"skill"` or `"system_prompt"`. Both are optional, as are `label` and `description`. They belong to the `Variant` object in the hillclimb/v2 `state.json`, whose single required field is `id`, for example `"v1"` or `"baseline"`.

```json
{ "id": "v2", "target": "tools", "change_rationale": "Clarified the tool descriptions." }
```